**How does the Common Room weekly brief gather information on each company and the people I'm meeting?**

It draws on two other skills from the Common Room plugin. For every confirmed meeting, the `weekly-prep-brief` skill has Claude use the account-research skill to build an account snapshot and the contact-research skill to build a profile for each external attendee. A meeting with three outside attendees would therefore get one account snapshot and three contact profiles. The skill asks Claude to run this research in parallel where possible.